A computer use request that returns a 400 error after a switch to Claude Mythos 5.2 may still be declaring the older tool. Outside Amazon Bedrock, `claude-mythos-5-2` does not accept a `tools` entry of type `computer_20251124`; Bedrock is the one platform where that entry keeps working. The fix has two parts: change the agent loop so that it handles the newer toolset, and declare `computer_toolset_20260801` instead of the old type.